Procurement at a magazine publisher is simplest when software comes from Amazon's cloud catalog, so the engineer building a "related articles" panel checks whether a text-vectorizing model can be found there.

The panel needs embeddings, numbers that represent text so that semantic similarity can be measured. Anthropic does not make an embedding model, and Claude Platform's embeddings guide covers Voyage AI by MongoDB as one outside provider. Voyage AI models are available on AWS Marketplace, listed under MongoDB's seller profile, which is the name to look for there.

Deployment instructions are in the MongoDB documentation, on the page "Deploy Voyage AI models using AWS Marketplace" at https://www.mongodb.com/docs/voyageai/management/aws-marketplace/. This route exists alongside the Atlas Embedding and Reranking API, which is reached with a model API key created in MongoDB Atlas.